**Gateway (Claude Tag)**

A gateway in Claude Tag is a service your organization runs between Claude and its internal systems. Each request Claude sends to it carries a short-lived, signed identity token that names your organization and the agent making the request, where an agent is Claude's identity in one Slack channel. The gateway verifies that token, decides what the agent is allowed to do, and then forwards the request using your own credentials. Claude holds no long-lived credential for your systems under this arrangement.